Get Eligibility List is the endpoint in the Claude API's beta User Profiles API that reads one version of an eligibility list. It is a GET request, with `eligibility_list_id` in the path:

```
GET /v1/user_profiles/eligibility_lists/{eligibility_list_id}
```

The endpoint is not open to every caller. Only platforms that Anthropic has approved for this can use it.